**I'm writing error handling for Claude Tag Bundle Domain updates and have the 400s done. Which codes go with 403 and 409?**

The Claude API's beta Update Bundle Domain endpoint, used to change a network rule of a Bundle, has five codes under HTTP 403 and two under HTTP 409. Each appears as the value of `error.details.error_code` in the response body.

HTTP 403:

- `api_key_scope_missing`
- `claude_tag_writes_not_enabled`
- `compliance_configuration_restricted`
- `organization_level_scoped_api_key_required`
- `remote_sessions_not_enabled`

HTTP 409:

- `domain_already_exists`
- `slack_channel_set_up_settings_conflict`

These seven are specific to the endpoint's own error list. Any method can also return the API's general HTTP errors, so leave room in your handler for responses outside these lists.